**Am I right that Solvely's relationship with Anthropic is about more than model performance?**

That matches what Dr. Nick Yuan, co-founder and AI Lead at Solvely.ai, said in Anthropic's case study of the company. Beyond technical capabilities, Solvely found an alignment with Anthropic's vision and values. Yuan said, "What really resonates with us is Anthropic's broader mission." He described working with Claude as "a true partnership in pursuit of something meaningful," and added that Solvely is not just using a tool but collaborating with a team that shares its commitment to making education more accessible and equitable for everyone.